A bare `mount_path` value is not where the agent finds a file in Claude Managed Agents (beta). `mount_path` is the optional field on a file resource (an uploaded file attached to a session), and the platform roots it under `/mnt/session/uploads/`. With the TypeScript entry below, nothing is mounted at `/data.csv`; the file is at `/mnt/session/uploads/data.csv`. A prompt that directs the agent to the file should therefore spell out that full path.

```ts
{ type: "file", file_id: file.id, mount_path: "/data.csv" }
```